**A flowchart for the on-call binder**

An elevator maintenance firm wants a short card telling whoever is on duty what to do after repeating a failed first-time publish of its inspection-checklist plugin.

For a resent Create a plugin request, Claude Platform's Plugins API gives three cases to put on the card:

- **Success.** Almost certainly the earlier attempt saved nothing. Use this response.
- **`409 plugin_name_taken`.** A plugin with that name exists. If `details.plugin_id` is present, get that plugin, and keep it only if it is yours and its `created_at` is not earlier than the first attempt, allowing for clock differences.
- **Anything else.** Treat it as a fresh failed upload. For example, fix the cause of a `400`, `401`, `403` or `413`, and wait out `retry-after` on a `429`.

The resend works as a test because a marketplace normally allows one plugin per name.